Asked to write a one-line inventory entry for each extension her team wants to try, an IT coordinator needs to know how much a local meeting-recording plugin brings with it once it is added to Claude.

For Minutes Conversation Memory, the Claude marketplace listing gives the counts directly: 34 tools, 11 resources, an interactive MCP App dashboard and 6 prompt templates. The tools are named actions such as `start_recording`, `search_meetings` and `track_commitments`. The plugin records, transcribes and searches meetings, voice memos and dictation on the user's own machine, and these components are what it provides around that work. Her inventory entry can read: Minutes Conversation Memory, 34 tools, 11 resources, an interactive dashboard delivered as an MCP App, 6 prompt templates.